Built-in tools and an MCP (Model Context Protocol) server do not require separate agents in Claude Managed Agents (beta). One agent gets both by listing two entries together. The Python example below leaves `web_fetch` and `web_search` disabled and uses the `auto` permission policy, so a call may stop and wait for approval. An unattended run should reply `deny` to paused calls; blanket `allow` replies are never the right handling. The two entry types are `agent_toolset_20260401` and `mcp_toolset`.

```python
agent = client.beta.agents.create(
    name="MCP Agent",
    model="claude-opus-5-6",
    mcp_servers=[
        {"type": "url", "name": "my-tools", "url": "https://my-mcp-server.example.com/sse"},
    ],
    tools=[
        {
            "type": "agent_toolset_20260401",
            "default_config": {"enabled": True, "permission_policy": {"type": "auto"}},
            "configs": [
                {"name": "web_fetch", "enabled": False},
                {"name": "web_search", "enabled": False},
            ],
        },
        {"type": "mcp_toolset", "mcp_server_name": "my-tools"},
    ],
)
```